**Code review: a Linked billing button that submits a form**

This pull request adds a Linked billing button to a web app that uses Claude Platform OAuth. The app's route requires a `POST`, so the author replaced the usual `<a>` element with a form. Here `/your-route` stands for the app's own back-end route.

```html
<form method="post" action="/your-route">
  <button type="submit" class="claude-button claude-button-dark">
    <!-- the same logo SVG and words as the <a> version -->
  </button>
</form>
```

**Markup: approved.** When a route needs a form submission, a `<button type="submit" class="claude-button">` inside a form is the right substitute. The form's action is the route, and the same button styles apply. Placing `claude-button-dark` beside `claude-button` correctly selects the dark button.

**Content Security Policy: change requested.** The app's policy has a `form-action` directive, and the route redirects to `https://auth.claude.com`, so that origin must be added to the directive. The policy also blocks inline styles, which means the button's CSS rules belong in the style sheet rather than in a `<style>` block. The logo itself needs no Anthropic host in the policy, because the element holds it.

**Rollout: add to the description.** Merging the markup does not cover the app's lifecycle. For Linked billing, a developer can add test users to the app, publish the app, and change or delete it. The pull request should say which test users will be added and who is responsible for publishing.

**Beta status: add to the description.** Claude Platform OAuth is a Beta Service, which is prerelease software. Its endpoints, parameters and behavior can change during the beta, and it might not be suitable for production use. Whoever approves publishing should weigh that warning first.